The developer of a sales enablement tool plans to paste long slide-building instructions into the prompt whenever a user mentions a deck, using her own keyword check to decide when.

Agent Skills in the Claude Messages API make that check unnecessary. A Skill is packaged expertise, listed in `container.skills` alongside the required code execution tool in `tools`. In a request to `claude-opus-5-6` that includes the `pptx` Skill, Claude matches the task to the relevant Skill automatically: a request for a presentation leads it to the PowerPoint Skill.

Loading happens in stages, called progressive disclosure. At the first level, Claude has only each Skill's name and description. Once a Skill proves relevant, Claude loads its full instructions, which is the second level. It then runs the Skill's code to create the presentation. Her prompt only has to describe the deck.